The Zoom OAuth authorization URL begins the sign-in for Zoom MCP. The Zoom plugin's OAuth guide builds it from the app's client ID and redirect URI:

```
https://zoom.us/oauth/authorize?response_type=code&client_id=YOUR_CLIENT_ID&redirect_uri=YOUR_REDIRECT_URI
```

The Zoom user who should authorize the app signs in and approves the requested scopes. The `code` value is then copied from the redirect URL.